To tell whether an event in a Claude Enterprise audit log came from iOS or Android, read the `client_platform` column, which corresponds to mobile platforms. For details on the program that executed the event, the place to look is `user_agent`, where the event's User Agent header is stored. Code that parses an export should allow for None in either column, since each is populated only when the information is available.